**Dropping one connector and keeping the others**

Jonas is a product manager who writes small scripts with Claude Code. Claude Code fetches his claude.ai connectors (the MCP connectors tied to claude.ai), and he wants most of them, except Slack. His workaround was `disableClaudeAiConnectors`, but that turned off all of the fetched connectors at once.

For blocking individual connectors, the setting to use is `deniedMcpServers`. A `serverName` entry in this denylist also accepts a claude.ai connector's display name, such as `"claude.ai Slack"`. Jonas removes the blanket switch and adds this to his user settings, `~/.claude/settings.json`:

```json
{
  "deniedMcpServers": [
    { "serverName": "claude.ai Slack" }
  ]
}
```

An entry in user or managed settings can block the connectors that Claude Code fetches itself. The Slack connector is now blocked, while Claude Code continues to fetch the rest.